# Auto caching or explicit breakpoints on the Claude API: a decision guide

Prompt caching on the Claude API stores a processed prompt prefix server-side, and a breakpoint marks where that prefix ends. There are two ways to place one.

| Approach | How it is set | What you get |
|---|---|---|
| Auto caching | `cache_control={"type": "ephemeral"}` at the top level of the request | One breakpoint that slides forward as the conversation grows |
| Explicit breakpoints | `cache_control` markers that you put on blocks | Up to four markers, positioned where you choose |

Auto caching is the simplest start. Move to explicit breakpoints in any of these situations.

**Layers of the prefix change at different rates.** A policy manual rarely changes, while the context of an insurance claim changes with each claim. With your own markers, the upstream manual keeps hitting the cache when the downstream claim context changes.

**Separate requests should share one cache.** Lead with the stable text, end it with a breakpoint, and append the per-request text as an uncached suffix, as in this Python SDK `system` value:

```python
system=[
    {"type": "text", "text": MANUAL, "cache_control": {"type": "ephemeral"}},
    {"type": "text", "text": intake_packet(cid)},
]
```

The reverse order fails: with variable text in front, the bytes differ from the start of the system block and every request pays a new cache write.

**Content deserves different lifetimes.** Explicit markers allow mixed TTLs (time to live), such as one hour for persistent material like the manual and five minutes for something short-lived like conversation history.

**The agent loop is busy.** Cache lookup scans back only about 20 content blocks from a breakpoint. An agent that appends more than roughly 20 blocks between calls outruns that window, and explicit breakpoints are useful there.